# Support thread: CI says our federation rules may not exist

**Priya:** We added `anthropic_federation_rule` and `anthropic_service_account` to the same Terraform configuration as our agents, on the Claude API. I applied it first with my admin login. CI now fails `terraform plan` with "Cannot tell whether the resource exists". Did something delete them?

**Jonas:** Probably not. How does CI authenticate to the Anthropic Terraform provider?

**Priya:** Federation environment variables. The rule grants `workspace:developer`.

**Jonas:** The provider treats a token from those variables as a federation profile. A `workspace:developer` rule is exactly what Managed Agents resources require, and no other scope works for them. Organization resources require a rule with `org:admin`. Without that scope, the API answers "not found" for service accounts, workspace service accounts and federation resources, so Terraform can't distinguish missing from hidden. Plan, apply and destroy all stop, and the resources stay in state.

**Priya:** Can CI use our Admin API key for those?

**Jonas:** No. Service accounts, workspace service accounts, federation issuers, federation rules and federation rule workspaces have endpoints that take only an `org:admin` token. An API key gets a clear refusal there, not "not found". That goes for Admin API keys, workspace-scoped Developer API keys, and personal or service account keys scoped to the organization.

**Priya:** So what fixes it?

**Jonas:** Give the provider block that manages those resources a credential with `org:admin`, then rerun the command. The user or service account behind it must hold the admin organization role. One more limit: some changes need the Claude Console even with `org:admin`, and managing a federation rule that grants `org:admin` is one of them.